Diego's webinar tool checks once, on joining a Zoom meeting, whether anyone is showing a screen. A speaker who begins presenting ten minutes later goes unnoticed, and Diego needs the app to be told when that happens.

To know when screen sharing starts or stops in the Zoom Meeting SDK for Windows, an app implements a share controller event listener. The class derives from `ZOOMSDK::IMeetingShareCtrlEvent` and includes the header `meeting_service_components/meeting_sharing_interface.h`. The partner-built Zoom plugin in Anthropic's knowledge-work-plugins repository names its version `MeetingShareCtrlEventListener` and registers it on the share controller with `g_shareController->SetEvent(g_shareEventListener)`. An excerpt of the declaration shows the callback that reports status changes:

```cpp
#include <meeting_service_components/meeting_sharing_interface.h>

class MeetingShareCtrlEventListener : public ZOOMSDK::IMeetingShareCtrlEvent {
public:
    virtual void onSharingStatus(
        ZOOMSDK::SharingStatus status,
        unsigned int userId
    ) override;
    // ... other overrides
};
```